`claude-fable-5-1` is the plain, unprefixed model ID of Claude Fable 5.1. It is the correct value on each of these platforms:

- Claude API
- Claude Platform on AWS
- Microsoft Foundry
- Claude Models on Google Cloud (Google managed)
- Claude Models on Google Cloud (Anthropic managed)

Claude Platform on AWS appears in this group, while Amazon Bedrock does not: Bedrock uses `anthropic.claude-fable-5-1`, and Amazon Bedrock (bedrock-runtime) uses `global.anthropic.claude-fable-5-1`.